# Worked Example: A `.env` File for a Zoom Service That Receives Events

Suppose a developer is building a server-to-server service that calls the Zoom REST API and also receives webhook events from Zoom. To decide what goes in the project's `.env` file, the developer follows the environment variables reference in the `rest-api` skill of the Zoom plugin, which lives at `partner-built/zoom-plugin` in Anthropic's knowledge-work-plugins GitHub repository.

The starting point is the reference's list of five standard keys: `ZOOM_CLIENT_ID`, `ZOOM_CLIENT_SECRET`, `ZOOM_ACCOUNT_ID`, `ZOOM_REDIRECT_URI` and `ZOOM_WEBHOOK_SECRET`. The developer checks each against the service.

1. The client ID and client secret are required, so both go in.
2. Because this is a server-to-server service integration, it runs in Server-to-Server (S2S) OAuth mode, where `ZOOM_ACCOUNT_ID` is required for the account token grant. The developer copies it from the Server-to-Server OAuth app credentials in Zoom Marketplace.
3. The service receives events, which is the condition under which the reference requires `ZOOM_WEBHOOK_SECRET`. This value is used to validate the signatures of webhook events, and it sits in Zoom Marketplace under Event Subscriptions -> Secret Token.
4. `ZOOM_REDIRECT_URI` is tied to User OAuth mode, so this service leaves it out.

With placeholder values, the file contains four of the five keys:

```bash
ZOOM_CLIENT_ID=your_client_id
ZOOM_CLIENT_SECRET=your_client_secret
ZOOM_ACCOUNT_ID=your_account_id
ZOOM_WEBHOOK_SECRET=your_secret_token
```

If the same service only called the API and received no events, the `ZOOM_WEBHOOK_SECRET` line would not be required, and three keys would remain.